**Q: What has to be installed in my own sandbox image for a self-hosted Claude Managed Agents server?**

The sandbox image, the container image in which a session's worker runs, needs four packages:

- Git, version 2.38 or later
- `curl`
- `jq`
- ripgrep, which the worker's `grep` tool uses for searching

On Kubernetes, add a fifth: an `nc` that supports `-z`, `-w`, and IPv6. The sandbox's startup checks use it, so confirm that the `nc` you install has all three capabilities.

Packages are one part of the image. It also needs shell settings (`histchars`, `HISTFILE`, `INPUTRC`, and `TERMINFO`) and two scripts from the release archive, installed as `cma-with-repositories` and `cma-with-egress`.